To work with Open Targets Platform data on drug targets and diseases from Claude Code, first add the marketplace that holds the plugin:

```
/plugin marketplace add anthropics/life-sciences
```

Next, install the plugin from it:

```
/plugin install open-targets@life-sciences
```

Restart Claude Code, then check the server's connection:

```
/mcp
```

A connected server confirms that the Open Targets integration is set up.